To weigh several new-build residences against each other by location, a user of the M2Immo plugin for Claude can have them compared and shown on a map, with distances to reference places (work, train station, school) and PDF plans. The residences are drawn from the M2Immoneuf catalogue. The skill that handles this is `comparer-programmes-et-lieux`.